Moving a member to the **Custom** role type takes them off the built-in Admin role, which matters when an Enterprise-plan Owner makes a current Admin a Claude Tag admin. That member's new role should set **User Management** to **Can manage** and **Analytics** to **Can view**, both under **Admin controls**. The role starts from **Add role** in **Organization settings > Roles**, where you name it, leave **Capabilities** and **Connectors** as they are, and, before selecting **Save**, open **Admin permissions** and choose **Can manage** for **Claude Tag Admin** under **Product controls**.